After moving from a small consultancy on a Claude Team plan to a large firm on an Enterprise plan, an analyst notices that his Cowork tasks no longer run remotely the way they did at his old job. He asks the firm's owner whether something is broken.

Nothing is. In organizations where **Chat** and **Cowork** are separate options, remote sessions have a switch of their own, **Cowork in the cloud**, found in **Organization settings > Cowork**. Team plans have it on by default, and an owner may turn it off whenever they like. Enterprise plans have it off by default, so the firm's owner has to turn it on. For an organization that has enabled HIPAA, whether Cowork in the cloud is available at all is covered in the Unified Claude Coverage for HIPAA customers article.